`src/resources.ts` is the file in the Linear × Claude Managed Agents quickstart (anthropics/claude-quickstarts) that supplies the bridge with its agent and environment IDs. It reads them from `claude-lock.json`, the lockfile that `ant apply` writes when it creates those resources. Where the lockfile has no entry, `src/resources.ts` falls back to `CLAUDE_*_ID`.